Tomás, a release engineer, kept a sticky note of everything he had left running in a long Claude Code session: a repeating build check, a job set for later and two side branches of the conversation. He wanted one list and a way to cancel items.

The `/tasks` command is that list. Claude Code 2.1.329 (November 19, 2026) added the session's scheduled tasks, `/loop` wakeups, the goal and the conversation's forks to `/tasks`. Pressing x on one of them stops it, after Claude Code asks first.

The same release changed how background work is counted. The `/tasks` header and the footer's background count became one number that covers shells, monitors, MCP calls, agents, workflows and scheduled tasks. Tomás can read that number in the footer, type `/tasks` to see the entries, and press x on the build check he no longer needs.